# Read Versus Write: Zoom Video Channel and Zoom Commerce Scopes Compared

The classic OAuth scopes reference in the Zoom plugin for Claude (in Anthropic's knowledge-work-plugins repository) lists the APIs associated with each Zoom scope, meaning each named permission an app can hold. Video channels and Zoom Commerce both split viewing from changing.

| Area | Read scopes | Write scopes |
|---|---|---|
| Video channels | `video_mgmt_channels:read`, `video_mgmt_channels:read:admin` | `video_mgmt_channels:write`, `video_mgmt_channels:write:admin` |
| Zoom Commerce | `zoom_commerce:read:admin` | `zoom_commerce:write:admin` |

**Video channels, read side.** Both read scopes cover five APIs for viewing channel information: List channels, Get channel details, List channel permissions, List channel videos and List channel playlists.

**Video channels, write side.** Both write scopes manage channels. They cover creating, updating and deleting a channel, Channel actions, creating, updating and deleting channel permissions, and adding or deleting channel videos and channel playlists.

**Commerce, read side.** `zoom_commerce:read:admin` gives an account admin read access to the Zoom Commerce API. It reaches a Zoom partner's quotes, orders, deal registrations, campaigns, paid and trial subscriptions, subscription changes and associated accounts. It also reaches invoices and billing documents for distributors or resellers (including PDFs), attached files, the product catalog and the downloadable pricebook.

**Commerce, write side.** `zoom_commerce:write:admin` gives an account admin write access: creating end customer accounts, adding contacts, creating and updating deal registrations, creating, updating and submitting subscription quotes for provisioning, creating subscription orders, previewing delta metrics for orders and quotes, and uploading PDF attachments to a deal registration or quote.

**Where they differ.** Channel scopes appear in both plain and `:admin` forms, while the two commerce scopes are listed only with `:admin`. The channel write scopes include delete APIs, and the commerce write scope lists none.